**Common Expression Language in Claude Tag domain entries**

Common Expression Language (CEL) is the language of `match.condition`, a field on the domain entries that allow or block requests in a Claude Tag Bundle. The field holds an extra condition on the request. The Claude Tag API (beta, for Claude Enterprise organizations) returns it but can't set it. With no condition, the value is `null`, which SDKs show as `None` in Python and Rust, `nil` in Ruby, `Optional.empty()` in Java, and `""` in Go.